**`ComponentProps<T>`**

`ComponentProps<T>` is the TypeScript props interface for custom React components in the UI State and Components System of the email agent demo (anthropics/claude-agent-sdk-demos). It has two members. `state`, of type `T`, carries the current UI state data. `onAction` is a function that triggers an action from the component, given an action ID and a parameters object, and it returns `void`.

```typescript
interface ComponentProps<T> {
  state: T;
  onAction: (
    actionId: string,
    params: Record<string, any>
  ) => void;
}
```